Graph Maker, a Claude marketplace plugin by Pagespool that turns numbers into graphs, makes two commitments about how it treats data. Its listing states: "A missing reading stays a gap, and no number is changed." By Pagespool's account, a reading absent from the user's data appears as a gap in the graph, and the figures that the user supplies are left as they are.